Before quoting a price, freelance developer Hana wants to scope a job for a catering company. The owner would like a tool that shows the staff's chat rooms in Zoom, drops a note into one of them or sends it privately to a single cook, and answers beneath an earlier message. Hana wonders whether these requests belong to one interface.

They match the typical needs that the Zoom plugin's team-chat API reference lists for the Zoom Team Chat API, which is the user-level API. The Zoom plugin is a partner-built Claude plugin in Anthropic's knowledge-work-plugins repository. Its list has three items: listing channels, posting to a channel or a direct message (DM), and thread replies. Hana can map the owner's three wishes onto them one for one. The reference gives `POST /v2/chat/users/me/messages` for sending a message and points to Zoom's official REST reference for the authoritative schema.